When an external OIDC identity needs an OAuth access token for Anthropic, something has to check the match conditions, resolve a target and mint the token for that target. In the Claude API's workload identity federation, that job is done by a federation rule. The beta API represents this authorization rule, which ties the outside identity to Anthropic, as a `BetaFederationRule` object.